With **Send file content** switched off, an AI security server never receives the content of a claude.ai upload in the file frame, the request that Anthropic sends for an Inference hooks file check (Claude Enterprise beta). The security team still has something to base a verdict on, because Anthropic reads the file's sensitivity labels first and passes them along with the metadata. This is how a team checks Microsoft Purview sensitivity labels (MIP labels) without opening the whole file.